What does a bare three-digit number mean in a mail error? A developer on a meal-kit subscription team is asking that after finding `the server answered 535` in the log of her self-hosted Claude Managed Agents server. She had typed the mailbox credentials by hand from a colleague's note while setting up emails from risk detection, the feature that reviews agent sessions.

This message points to the credentials. The fix is to correct `mail.username` or the mail password, which is set in the `CMA_MAIL__PASSWORD` environment variable. She compares both against the real account, finds a dropped character in the username, corrects it, and restarts the server. The `check-mail` command shows mail errors as well, so she can read this one there too.